**Can I post only the delayed result, since the API knows which job is pending?**

*It seems wasteful to send everything again.*

The API doesn't know. With async tools, the Claude Messages API reads a call's state only from the conversation, so each request carries the same `tools` and the full `messages` history. Take a `run_tests` tool used with `claude-opus-5-6`. The third request holds five messages:

1. The user's task.
2. Claude's `run_tests` call.
3. Your running result, a `tool_result` with `status: "running"`.
4. Claude's text and its `wait` call.
5. A `user` message with the wait result and the test outcome.

The second request had identical `tools` and the first three of these messages. Between the two requests no connection is open, and your application keeps track of which calls are running.